An online tutorial from a colleague shows how to hand Claude a set number of tokens for reasoning. A developer starting a crossword-construction tool on the Claude API is about to paste that pattern into new Claude Opus 4.6 requests.

The pattern is extended thinking, written as `thinking={"type": "enabled", "budget_tokens": 10000}` in the Python SDK. On the Claude API's Messages API, its status for Claude Opus 4.6 and Claude Sonnet 4.6 is deprecated, which makes it a poor base for new code. It would also block a later upgrade, because Claude 4.7 and later models reject such requests with a 400 error.

Adaptive thinking is the recommended alternative. The developer leaves out `budget_tokens`, sets the thinking type to `"adaptive"`, and picks an effort level to control depth and cost. Existing code that sets a budget may keep it until migration.